**Every cluster signs under its own URL**

Each Amazon EKS cluster has a unique OIDC issuer, whose URL shows up as `iss` in the tokens it signs. Anthropic's Workload Identity Federation mirrors that arrangement with one registration per cluster. The registration needs a label, the URL matching `iss` exactly, and a JWKS mode, which is discovery since the EKS JWKS endpoint is public. These become the `name`, `issuer_url` and `jwks` fields of a federation issuer, the last written as follows:

```json
"jwks": { "type": "discovery" }
```